**Q: If I run a Claude for Manufacturing skill twice for the same thing, I assume the dashboard behind it won't end up with a duplicate row. Am I reading that correctly?**

Yes, the contract rules require that. Some contracts in the plugin's `shared/contracts/` folder are stored records rather than handoffs between two skills. Their consumer is a live dashboard, which a later run rebuilds from the rows that earlier runs wrote, as described in `shared/live-dashboard.md`. Stored records follow the same rules as the other contracts and one additional rule: every write is keyed, so a re-run overwrites its own row and never adds a second.